The Expedia plugin for Claude, a travel-planning plugin that returns real-time prices and availability for flights and hotels, provides three tools. Its Claude marketplace listing names them as follows:

```
search_hotels
search_flights
get_hotel_pdp_offers
```

Two of the three tool names refer to hotels, and one refers to flights. The plugin is currently available for travelers in the US.